**More data is better, so I'll query the whole quarter to see what share of Claude requests carry a user profile ID. Any downside?**

There are two. A long range can time out, and it also counts traffic from before you started sending user profile IDs. Use a short, recent range such as one day, with `group_by[]=user_profile_id`, `limit=1000` and no `time_bucket_width`.

Allow for delay as well. Data typically appears within 4 hours and can take up to 24 hours, so the newest requests may be missing. The report comes from the Usage and Cost Analytics API, which is in beta, and this measurement works on the Claude API and Claude Models on Google Cloud (Anthropic managed).